For each new client, a developer at a wedding planning platform planned to run a small find-and-replace script. It would take a generic AWS command, insert the platform's own identifier and the venue chain's identifier, and email the result to the chain's IT person, who keeps the chain's Amazon S3 bucket.

The script isn't needed. When a customer-held bucket is set up for Enterprise Frontier Safeguards (EFS) on Claude Platform, the **Connect storage** dialog box has a step named Create in AWS. The commands in that step already include two values: the platform's organization ID and the customer's user profile ID. The venue chain runs the file from that step, and no other file.

The generic command shouldn't be rebuilt from the setup files printed in Anthropic's documentation either. They are review-only copies with the placeholder `o-xxxxxxxxxx`, and a setup made from them fails **Test setup**.